A museum's audio-guide backend is written in a language with no Anthropic client, so its developer is assembling HTTP requests by hand and wants them routed through the US. He needs to know which value goes where.

A raw InvokeModel call to Amazon Bedrock's `bedrock-runtime` endpoint splits the details across three places. The region appears twice, in the host and in the signing scope. The model ID, with its `us.` regional prefix, sits in the URL path. The JSON body holds `anthropic_version`, `max_tokens` and `messages`. For Claude Opus 5.6:

```bash
curl https://bedrock-runtime.us-west-2.amazonaws.com/model/us.anthropic.claude-opus-5-6/invoke \
  --aws-sigv4 "aws:amz:us-west-2:bedrock" \
  -u "$AWS_ACCESS_KEY_ID:$AWS_SECRET_ACCESS_KEY" \
  -H "x-amz-security-token: $AWS_SESSION_TOKEN" \
  -H "content-type: application/json" \
  -d '{
    "anthropic_version": "bedrock-2023-05-31",
    "max_tokens": 1024,
    "messages": [{"role": "user", "content": "Hello, world"}]
  }'
```

The chosen region must be one that `us.` covers, and `us-west-2` qualifies.